**Q: I tried to pre-approve only certain calls to an MCP tool in Claude Code by adding a specifier to the allow rule, the way `WebFetch(domain:example.com)` narrows WebFetch. Now nothing gets approved. What did I do wrong?**

The specifier is the problem. In Claude Code, an allow rule for an MCP tool that carries a specifier meant to permit only some of the tool's calls doesn't match any call at all. A permission update refers to this specifier as `ruleContent`, so the same advice applies there.

Write MCP allow rules with the name alone, for example:

```json
{
  "permissions": {
    "allow": ["mcp__puppeteer__puppeteer_navigate"]
  }
}
```

If your goal is to keep certain calls from running, approach it from the blocking side: Claude Code can block some of a tool's calls by matching on an input parameter.